Which Claude models know how much room they have left while they work? Only two do so throughout a conversation: Claude Haiku 4.5 and Claude Sonnet 4.5. Each can pace a long-running task on the Claude API by the part of its context window that remains, where it would otherwise be estimating the token count. Claude Platform calls this tracking context awareness.